**Disk-full handling in Claude Code 2.1.309**

Disk-full handling was improved in Claude Code 2.1.309 in two cases. A Bash command cut off by a full disk now says so and names the folder to free up. Starting Claude Code on a full temp volume prints a clear message instead of a raw ENOSPC error.